The `elicitation` capability is how a Model Context Protocol (MCP) client announces that it can handle server requests for user input. In the 2026-07-28 specification, a client that supports elicitation MUST declare this capability in `_meta.io.modelcontextprotocol/clientCapabilities`, and it MUST do so on each request. This declaration advertises both form mode and URL mode:

```json
{
  "_meta": {
    "io.modelcontextprotocol/clientCapabilities": {
      "elicitation": {
        "form": {},
        "url": {}
      }
    }
  }
}
```